A regulation's enforcement date is often later than its effective date, and there may also be a phase-in, so timing has to be settled before a gap analysis begins. Applicability has to be settled as well, by asking whether the company has data subjects in the jurisdiction, whether it meets revenue, user count or data volume thresholds, and whether a sector carve-out exists. Both checks belong to the scoping step that opens reg-gap-analysis, a skill in the privacy-legal plugin of Anthropic's claude-for-legal repository.